**I've used Claude for a while and don't need another intro to chatting. Does the scientists' course leave me with anything concrete?**

It does. In AI Fluency for Scientists (beta), a Claude Academy course, you build three things:

- **A workspace** in which Claude already knows your research, which means you can stop explaining it each time.
- **An agent** that looks for the new papers in your field and gives you a report every week.
- **A benchmark of five tasks** that tells you whether a new model is better at your work.

The benchmark exists because new models arrive often and their public scores say little about your own tasks. With your own set, you can tell in minutes whether a new model improves on them.